**REVIEW.md (anthropic-sdk-csharp): unknown members and hand-written lists**

`REVIEW.md` in anthropics/anthropic-sdk-csharp, the repository of the Anthropic SDK for C#, reports as Important any code that fails on an enum member, union variant or field that the current version does not know. It gives the same label to a hand-written list of fields, variants or names that generated code also carries, when a missed member would cause a bug and the list has no tripwire test to catch the omission.